Habit takes the developer of a car-rental damage-report tool straight to the Azure vault's own access page whenever an application needs permissions. Today the application is Anthropic's, which must use one company-held key for the tool's Claude data, and that habit leads to the wrong screen.

For a customer-managed encryption key (CMEK) in Azure Key Vault, the role for Anthropic's service principal is assigned on the individual key and not on the vault. In the Azure portal:

1. Open the key vault, select **Keys**, and open the key itself.
2. On the key's **Access control (IAM)** tab, click **Add > Add role assignment**.
3. On the **Role** tab, select **Key Vault Crypto Service Encryption User** and click **Next**.
4. On the **Members** tab, click **Select members**, search for `anthropic-cmek-client-us`, select it, click **Select**, and click **Next**.
5. On the **Review + assign** tab, click **Review + assign**.